A network administrator at an engineering firm blocks outbound traffic by default, and the fleet includes laptops that haven't been updated in a while. She has been asked what has to be in place before the Salesforce plugin for Claude Desktop rolls out.

One requirement depends on the version. Devices running Claude Desktop before 20.12914.0 need Git installed in order to fetch the Salesforce plugin marketplace, the source the plugin is installed from. She checks the older laptops for Git.

The other requirement applies to every version of Claude Desktop. Devices need outbound HTTPS access to three destinations:

- `github.com`
- `api.salesforce.com`
- the organization's Salesforce login host

The login host might be the shared `login.salesforce.com` or a My Domain address such as `yourorg.my.salesforce.com`, so she asks which one the `salesforce` MCP server entry uses.